Tier 3 of the task audit in Anthropic's eval-audit-and-sweep skill is a per-task LLM auditor, meant for eval sets beyond a few hundred items. It runs one isolated model call per task with a tight audit prompt, collects a structured verdict from each and aggregates them. Claude asks the user first, since the budget is theirs: "I can run a per-task auditor over all N tasks, estimated cost ~$X. Want me to?" After the run, Claude clusters results by flag type and surfaces the top issues with example task IDs.